**`order_by` decides the sequence of `data`**

`order_by` ranks the rows in `data` for Claude's beta Usage and Cost Analytics API. Every row states its own `starting_at` and `ending_at`, keeps dimensions in `group`, and keeps metrics in `usage` or `cost`. No row exists for a combination without usage or cost. The legacy Usage and Cost API was organized by time instead: `data` listed buckets oldest first, empty ones included, and each bucket's `results` entries placed dimensions and metrics side by side.